**Steadybit's AI and experiment suggestions**

Steadybit, a reliability and chaos engineering platform, has its own AI. The Claude marketplace listing for the Steadybit connector states that "Steadybit's AI can suggest experiments tailored to a service and its weak points." The listing attributes these suggestions to Steadybit's AI and places them among the connector's capabilities for designing and running chaos experiments.